**Briefing: Results Deepgram reported from Claude**

*Company.* Deepgram, a software startup in North America, builds real-time speech-to-text, text-to-speech and a Voice Agent API that has Claude built in. It also rebuilt its own engineering on Claude end to end, in an effort named DG2. The figures below come from Anthropic's case study of the company.

*Durable code.* An internal cohort analysis at Deepgram grouped developers by how much they used Claude and tracked how often their code was later replaced. Code that stayed in the codebase counted as durable. Regular and power Claude users produced durable code at roughly 4–10x the rate of non-users. The same analysis carried a warning: the heaviest use drove about 9x higher churn. Deepgram responded by setting higher test-coverage standards for Claude-generated code.

*Incident triage.* Triage of customer incidents used to be a multi-day back-and-forth. With Claude it returns verified root causes in minutes.

*Other figures.*

| Measure | Reported result |
|---|---|
| Claude-written code on the most productive engineering team | roughly 95% |
| Documented gains on team projects | 3–5x |
| Gains that individuals reported on routine work | more than 2x |
| Legacy research stack replaced by a new agent-native environment | roughly 80% |

*Reading the numbers.* Each figure has its own scope. The 95% share applies to one team and is not a company-wide figure, the "more than 2x" result is what individuals reported, and the 4–10x range comes from Deepgram's own internal analysis.